A bioinformatics developer wants a short Python script that turns a cell counter's CSV into standardized output, and he needs to see which instrument names he can pass.

The supported-instruments reference of the instrument-data-to-allotrope skill, in Anthropic's Bio-Research plugin, uses the allotropy library for both jobs. `Vendor`, imported from `allotropy.parser_factory`, is the enum of supported vendors, so looping over it and printing `v.name` and `v.value` lists them all. `allotrope_from_file`, imported from `allotropy.to_allotrope`, takes a file path and a `Vendor` value and converts the file to ASM, the Allotrope format. The example below converts a Beckman Coulter Vi-CELL BLU CSV.

```python
from allotropy.parser_factory import Vendor
from allotropy.to_allotrope import allotrope_from_file

# List all supported vendors
for v in Vendor:
    print(f"{v.name}: {v.value}")

# Convert file
asm = allotrope_from_file("data.csv", Vendor.BECKMAN_VI_CELL_BLU)
```